# Why the Asana V2 connection needs your own app and a localhost redirect

Two features of connecting Claude Code to Asana's V2 MCP server, as laid out by the Asana plugin in anthropics/claude-plugins-official, can look odd at first. Each has a stated reason.

The first is that the user supplies the credentials. Asana's V2 server does not support Dynamic Client Registration, so there is no zero-config connection, and each user brings a client_id and client_secret of their own. These come from an OAuth app that the user creates a single time in the Asana developer console at https://app.asana.com/0/my-apps. After creating the app, the user adds a Redirect URL under **OAuth** and copies the Client ID and Client Secret.

The second is the address of that redirect, which must be entered exactly:

```
http://localhost:8080/callback
```

Pointing it at `localhost` is not a mistake. Claude Code is a local client, so the OAuth callback, which carries the authorization code back after consent, is caught by a listener on the user's own machine.

The port number in this address appears a second time, in the command that adds the server to Claude Code. That command, `claude mcp add`, is given the option `--callback-port 8080`. The value passed to `--callback-port` has to match the port in the registered redirect, which is why 8080 is found both in the Asana app's settings and on the command line.